**The `SaaS positions` section of the commercial-legal CLAUDE.md**

`SaaS positions` is a heading in the playbook file of the commercial-legal plugin in Anthropic's claude-for-legal repository, kept at `~/.claude/plugins/config/claude-for-legal/commercial-legal/CLAUDE.md`. The saas-msa-review skill says it should separate contract terms into three groups: terms the team will always push on, terms it fights over only for material deals, and terms it lets slide. Where a team's playbook has not drawn those lines, the skill directs Claude to ask.